Every Monday, Sofia's logistics team asks the same questions: how traffic moved over the week, which endpoints produced the most errors, and where in the world requests came from. She rebuilds these views by hand each time and wants them kept somewhere the whole team can use.

Through the Bronto connector, Claude can create, find and re-run saved searches, with tags and custom visualizations. Useful views can be saved for a team in four forms: timeseries, top-lists, tables or geomaps. Sofia could ask Claude to save traffic as a timeseries, the worst endpoints as a top-list and request origins as a geomap, and to tag all three for the Monday meeting. The following week she can ask Claude to find those saved searches and run them again.